How can old and new desktop-control code be compared fairly when the target model refuses the old code? A developer faces this while moving a pharmacy-label printing bot to Claude Opus 5.5 on the Claude API, where the earlier computer use tool, `computer_20251124`, returns a 400.

Claude Opus 5 is the model on which to test. It accepts both `computer_20251124` and the current computer toolset, `computer_toolset_20260801`, so she can keep the model fixed while changing the request and the agent loop. The forms can't share a request, so she sends each version separately.

In the new version, the request declares `{"type": "computer_toolset_20260801"}` with no `name`, display dimensions or beta header. The loop reads the action from each `tool_use` block's `name` instead of `input.action` and echoes `"toolset_name": "computer"` in every `tool_result`. Once that works on Claude Opus 5, she switches to Claude Opus 5.5.